Your app returns a tool result to Claude Sonnet 5.5 over a Messages API stream, a few seconds pass with nothing new, and then a short note appears on what the model found and what it does next. That sequence is expected behavior. The note is a progress update, and a wait of several seconds before one is normal in a stream. Seeing its text requires the beta `thinking-display-updates-2026-08-18` together with the `"updates"` display value.